**Getting past the leading blocks to the answer**

A script prints the first content block of a Claude API response and finds tool definitions where it expected an answer. This happens with the MCP connector (beta) when the header is `mcp-client-2026-11-21` or `mcp-client-2026-09-15`. Each remote Model Context Protocol server that was asked for its tools during the request contributes one block at the front. Listing the types in the Python SDK reveals the order:

```python
print([block.type for block in response.content])
```

Select blocks by `type`, not by position. The leading ones have the type `mcp_tool_listing`.